An upgrade to a more capable Claude model can be treated as something that test results have to justify. A developer working this way builds on Claude Haiku 5.5, which is faster and more cost-effective, runs the use case through thorough testing, and compares performance against what the application requires. A move to another model happens only when a specific capability turns out to be missing. On Claude Platform this way of choosing a starting model is the efficiency-first approach.